**Is there anything in Anthropic's finance repo for putting together a diligence checklist on a PE deal?**

Yes. Claude for Financial Services, Anthropic's GitHub repository anthropics/financial-services, has a private-equity vertical plugin, and that plugin includes a slash command called `dd-checklist`. Vertical plugins in the repository bundle skills, slash commands and data connectors by financial-services vertical. The command is defined in `plugins/vertical-plugins/private-equity/commands/dd-checklist.md`, and its description reads:

```
description: Generate a due diligence checklist
```

The repository's README warns that nothing in it is investment, legal, tax or accounting advice. Its agents draft analyst work product for review by a qualified professional, and users are responsible for verifying outputs.